**Why does the anthropics/cwc-long-running-agents repo use a second agent to check the work? Can't the agent that built the feature just review it?**

The repository's position is that the builder shouldn't grade its own work. Its fresh-context evaluator primitive hands review to a separate subagent, defined in `agents/evaluator.md`. After each feature, you or your wrapper script invoke it. The subagent has no Write/Edit tools, and it examines the diff and the screenshots from a context window that never saw the build. It then returns one of two verdicts, `PASS` or `NEEDS_WORK`, along with specific findings. No hook runs it for you: the README lists its enforcement as "you invoke it." The repo presents its files as example ingredients rather than a turnkey harness.